A study manager on a neurology trial has a ranked list of promising sites but cannot yet tell where they are, whether they cluster in one region, or whether they have the right equipment.

Site Ranking, the Medidata connector service in Claude that ranks sites by predicted enrollment rate, supports these follow-up questions. She can ask Claude for the physical address of the top-performing sites in her indication, for the sites located in her countries of interest, and for the geographical distribution of top sites as a count by country or region. She can also ask, "Can you research which sites have access to advanced neuroimaging equipment like tau PET and the capability to perform lumbar punctures?" Access requires a subscription to Medidata's Intelligent Trials/Study Feasibility application, and that subscription access must match her queries.